All Claude API endpoints can be reached without a static API key, whether a workload calls them through Anthropic's first-party SDKs or through Claude Code. The condition on the identity side is that the provider be OIDC-compliant, and any provider meeting that condition is compatible. The Claude Platform feature offering this coverage is Workload Identity Federation (WIF), generally available since June 17, 2026.